# Worked example: responding to a leaked Claude Developer API key

A developer notices that a Developer API key, the secret their service uses to call Claude, was committed to a repository. Keys don't belong in source control, client-side code, or prompts, and any key that may have leaked should be disabled or deleted.

The developer opens the API keys page in the Claude Console (`platform.claude.com/keys/api-keys`), which has two controls for stopping a key. **Disable** is reversible, because **Re-enable** brings the key back. One condition blocks that return: while the organization's **Allow creating new API keys** setting is off, a disabled key can't be re-enabled. **Delete** has no way back.

They disable the key first. The Admin API now reports its `status` as `"inactive"`, and it would read `"active"` if someone re-enabled it. After the service is running on a new key, they delete the old one. It doesn't vanish from List API Keys, where it remains with `status: "archived"`.

The replacement goes into a secrets manager and onto the team's rotation schedule. Two further measures reduce the damage of another leak. An expiration, set when the new key is created, caps how long a stolen copy remains usable. IP allowlisting, a beta feature, restricts where a stolen copy works.